**I trim unused tools from `tools` to keep requests small. If I also delete the late result of a finished async call, can its tool go?**

No. The call's running result is still in `messages`, and it needs the custom tool's definition just as the late result does, so deleting only the late result changes nothing. The Messages API keeps returning a 400 containing `only when the call's tool is a custom tool that the request defines`.

Put the definition back, and include it in every later request, even though the call has ended. The requirement lasts as long as the running result remains in `messages`. If your real goal is to stop Claude from calling the tool, look at withdrawing it rather than deleting its definition.